For donor records, gift history, events and personalized communications held in Raiser's Edge NXT, Claude uses the Blackbaud connector. Looking up foundations and nonprofits with their profiles, financials and grant data calls for Candid. Discovering and researching causes in a database of validated nonprofits is the job of Benevity. All three are Model Context Protocol (MCP) connectors for Claude for nonprofits, offered on Team and Enterprise plans.